# Troubleshooting MCP Prompts

These entries cover the prompts feature of the Model Context Protocol (MCP), specification version 2026-07-28, through which servers expose prompt templates to clients.

**`prompts/get` fails with `-32602`.** This is the JSON-RPC code for Invalid params, and servers SHOULD return it in two common cases: the prompt name is invalid, or a required argument is missing. Compare the request's `name` and `arguments` with what `prompts/list` reports. Servers SHOULD validate arguments before processing.

**A request fails with `-32603`.** That code means Internal error, which servers SHOULD return for their own internal failures.

**Some prompts never appear.** The client may be reading only the first page. Clients SHOULD handle pagination for large prompt lists, which `prompts/list` supports through `nextCursor` in the result and `cursor` in the request.

**The prompt list goes stale.** Change notification is an optional flow. Both parties SHOULD respect capability negotiation, so first confirm that the server declared `listChanged`. Next, check that the client sent `subscriptions/listen` with `promptsListChanged: true` and got `notifications/subscriptions/acknowledged` back. Finally, verify that the client reacts to `notifications/prompts/list_changed` by calling `prompts/list` again, since that call returns the updated prompts.

**An audio message is malformed.** Audio content carries audio context for multi-modal interactions. Its data MUST be base64-encoded and accompanied by a valid MIME type, so look for raw bytes in `data` or an absent `mimeType`. The expected shape is:

```json
{
  "type": "audio",
  "data": "base64-encoded-audio-data",
  "mimeType": "audio/wav"
}
```